**Q: I provision Claude workspaces by script with the Admin API. Where do the inference geography settings go, and must I resend both on every update?**

Both go inside the `data_residency` object of a Create Workspace or Update Workspace request, not at the top level. The two fields are `allowed_inference_geos`, the list of geos that the workspace can use for model inference, and `default_inference_geo`, the fallback for requests that omit `inference_geo`. The relevant part of the body looks like this:

```json
{
  "data_residency": {
    "allowed_inference_geos": ["us", "global"],
    "default_inference_geo": "us"
  }
}
```

You don't have to resend both. In an update, a field that you leave out keeps its current value. The default must be among the allowed geos. Workspaces on Claude Models on Google Cloud (Anthropic managed) can't change these settings.